Airtree's planned internal Claude Cowork hackathon had drawn several ideas by the time Partner Jackie Vullinghs spoke with Anthropic. One was a portfolio snapshot portal giving anyone in the venture capital firm an instant read on a company's performance and key updates. Another was a travel briefing tool that automatically compiles what to know about the meetings and events in an itinerary. A third was automated fund analysis reporting that captures movements across periods, explains what drove changes and produces the summary reports needed for quarterly and half-yearly reviews.